**Q: New to this. If a language model has already read huge amounts of text, isn't it automatically good at answering questions? What makes Claude any different from a plain pretrained model?**

Pretraining alone doesn't produce that skill. A pretrained large language model (LLM) is first trained on unlabeled text, and such a base model is not inherently good at following instructions or answering questions.

Claude has gone through additional training and fine-tuning on top of pretraining, including RLHF (reinforcement learning from human feedback), which makes it more capable at a variety of tasks. This contrast between base pretrained models and Claude appears as a reference answer in the evaluation set of the Claude Cookbook guide "Retrieval augmented generation", published July 2, 2024.